At quarter end, two people at a distribution company face piles of files. Raj, in finance, has regional exports to check against budget files. Carla, who leads sales, has three months of call notes and wants to know why deals are stalling.

Anthropic presents Claude Cowork, its product for delegating file-based tasks to Claude, for both jobs. Raj points Claude at the folder of regional exports and budget files and comes back to a working spreadsheet with variances flagged and a note on what didn't reconcile. Carla points Claude at the quarter's call notes and receives a memo covering where every open deal stands, what the customer said was blocking it and which objections keep coming up. Each one is quoted from the note it came from.